**Worked example: a first modeling session with Claude and Autodesk Fusion**

Consider a hypothetical designer who wants to model in Autodesk Fusion by describing changes in words. She plans to use the Autodesk Fusion plugin from the Claude marketplace, which relies on the Fusion MCP server, the program that passes Claude's requests to Fusion.

She begins with the three requirements. Fusion is installed on her computer, so she starts it, because it has to be running locally. Claude Desktop is installed as well, and she configures it with the correct port. The remaining requirement is that the MCP server be enabled in Fusion. She opens Preferences, goes to General, then API, and enables Fusion MCP Server.

Now she uses what the plugin's listing calls session-based modeling: creating, modifying, and inspecting 3D geometry, sketches, and features through natural language prompts. Her session has three stages that match those three verbs.

- **Create.** She writes a prompt asking for a new sketch.
- **Modify.** She writes a second prompt asking for a change to a feature in the design.
- **Inspect.** She writes a third prompt asking about the 3D geometry that she now has.

Throughout, she keeps Fusion in view. The server offers real-time interaction, meaning that commands are sent to her active Fusion session and the results appear immediately in her design workspace. After the first two prompts, she can look at the workspace, see the outcome, and decide what to ask for next.